**Q: My understanding is that a fallback credit token makes the retry free and refunds the refusal. Right?**

Neither part holds. The token from fallback credit (Messages API, beta `fallback-credit-2026-07-01`) changes the price of one portion of the retry.

Prompt caches are separate for every Claude model. Retrying on another model therefore writes the conversation into that model's cache, and a write is priced higher than a read. When the retry includes the token, whatever the first model read from its own cache gets billed at the read price rather than the write price.

Everything else is unchanged. You pay for the refusal as usual, and the retry's remaining tokens are billed normally too.